A developer building a research assistant wants her agent to pull facts from official data providers and from current web pages, and she does not want to wire up a separate connection for each. Firecrawl, a North American software startup, addresses this with its Alexandria library. Alexandria gives AI agents a single API that covers three things: official data providers, Firecrawl's own indexes and the live web. Her agent would reach all three through that one interface. When she checks who else relies on the company, Anthropic's case study on Firecrawl gives her the scale: Firecrawl helps more than 1.5 million users pull information from the live web into the AI tools they already work in, and its customers include Replit, Zapier and Retell.